# How to grow a coding agent's toolset on the Claude API, starting from bash

This procedure applies to an agent whose harness (your code that receives Claude's tool calls and handles them) works on a repository of files.

1. **Ship bash first.** One bash tool lets Claude do nearly anything that can be scripted, so an early version covers a wide range of tasks. The price is visibility: every action reaches the harness as an opaque command string, identical in shape whether it lists a folder or pushes a branch.

2. **List what the harness cannot do with that string.** Four needs justify moving an action into a dedicated tool: gating it, rendering it, auditing it, or running it in parallel.

3. **Split out the read-only searches if speed matters.** Dedicated `glob` and `grep` tools change nothing, so the harness can mark them parallel-safe. Routed through bash, a harmless `grep` cannot be told apart from a `git push`, which is unsafe to run in parallel, and the harness has to run the commands one after another.

4. **Split out file writes if files can change underneath the agent.** A dedicated `edit` tool can perform a staleness check: it refuses a write when the file has been modified since Claude last read it. Bash cannot enforce that invariant.

5. **Leave the rest in bash.** An action with none of the four needs has no reason to move yet, and bash continues to supply breadth for it.

At the end of these steps the agent has `glob`, `grep` and `edit` for the actions that the harness must recognize, with bash handling the remainder.